Because CLAUDE.md is part of the prompt, brevity matters for anything added to it. A new entry should therefore take one line per concept, written as `<command or pattern>` - `<brief description>`, with the command or pattern first and a short description after the hyphen. Claude receives this reasoning and format in Step 3, Draft Additions, of `/revise-claude-md`, the command in Anthropic's claude-md-management plugin that captures learnings from a Claude Code session.